Tomasz maintains a tool server that runs on his laptop and lets Claude search his recipe database. He opens the developer portal at claude.ai/directory/manage, hoping to publish it, and reaches a field that wants an address beginning with `https://`. His server has no such address, because it only runs on the machine where it is started.

The field reflects a rule of Claude's Connectors Directory. Anything submitted as an **MCP connector** has to be a remote MCP server, meaning one hosted on the internet, and it has to be reachable over HTTPS. A local MCP server cannot be submitted by itself.

Tomasz has two ways forward. He can host the server on the internet behind an `https://` URL and submit that URL as an MCP connector, or he can keep it local and include it in a plugin, which is how a local server is distributed through the directory.